**Q: Where did Allow once go? My Code session in Claude Desktop 3P now shows "Allow for this session" when Claude wants a site in the built-in browser.**

That is expected on recent versions. In Claude Desktop on third-party (3P) 19.28495.1 or later, in a Code session on the device, the approval question about most sites offers **Allow for this session** in place of **Allow once**. The new choice is broader: **Allow once** covers a single page, while **Allow for this session** approves the site in that session for up to 24 hours.

Your organization's configuration can change this. Where the key `mcpPersistentAlwaysAllowEnabled` is `false`, the question about a site offers **Allow once**.